**Q: If I ask Claude a question through Subtotal: For Brands, whose data does the answer cover, and is a query allowed to run without bounds?**

According to its listing in the Claude marketplace, every answer from Subtotal: For Brands is scoped to your own team's data and access settings. Queries are read-only, and the listing says they are limited in three ways: the number of rows, the size of the response and the run time. A question about spend by retailer or repeat buyers therefore reads from your team's data within those limits. The plugin does have tools that change your account, and those are marked as write actions.